While writing a runbook for a ski resort's lift-ticket app, a developer wants a copy-paste command that shows which Anthropic organization a credential belongs to. His draft curl command carries only the credential header, and he assumes that is enough.

One header is missing. Raw HTTP calls to Claude Platform's Admin API, the organization-management endpoints under `https://api.anthropic.com/v1/organizations/*`, need an `anthropic-version` header on every curl request. The header names the API version, and `2026-10-21` is one example value:

```bash
curl https://api.anthropic.com/v1/organizations/me \
  -H "anthropic-version: 2026-10-21" \
  -H "x-api-key: $ANTHROPIC_API_KEY"
```

Each further command in the runbook, whether it lists members or invites, repeats that header. The version also shapes the response: on `2026-10-21`, some old fields, such as an API key's `workspace_id`, are no longer returned, and no error reports their absence.